A manufacturing shop owner reports a sales forecast to her business partners and fears an assistant might shift deals around and change the numbers. The `crm-autopilot` skill in Anthropic's small-business plugin limits Salesforce Opportunity writes to its cleanup path, and each one needs approval.

Only two fields can be written. `NextStep` is proposed from the next step the skill extracted, and `CloseDate` is proposed when the evidence names a date. Neither is saved until she approves. `StageName` and `Amount` are never written by this skill; it flags them and defers, on the reasoning that stage drives the forecast the owner reports to other people. The skill also never creates an Opportunity unprompted and never closes one.